**`https://claude.ai/admin-settings/usage/projects`**

`https://claude.ai/admin-settings/usage/projects` is the address of the spend by project or tag page, found under **Organization settings** in claude.ai. Grouping it by a tag key, such as `team`, shows Claude Enterprise usage and cost totals by project tag. The totals on this page include tags on chats and sessions. The Admin API that lets your own systems set project tags is in beta.